Every Monday, the manager of a small shoe brand asks two questions: how did sales go, and what is about to run out? Her developer is extending a merchant agent built on the anthropics/commerce-agents reference, where two merchant flows cover these questions.

The `performance-insights` flow uses `get_business_snapshot`, `query_metrics` and `get_campaign_performance`. It also uses `run_analysis`, but only when `enable_analysis` is set. Results are shown with `present_metrics`.

The `inventory-operations` flow uses `get_inventory_alerts`, `get_order_issues`, `get_pending_changes` and `stage_inventory_action`, and presents with `present_digest` and `present_change_preview`.

The developer adds each with the commerce-builder Claude Code plugin:

```
/add-commerce-flow performance-insights
/add-commerce-flow inventory-operations
```

Because `stage_inventory_action` is a `stage_*` tool, the command has the user restate the approval entries from the project's decision record before it is wired.